The `schema` field sits at the top level of a hillclimb state file (`state.json`, which passes from adapter to renderer in Claude Platform's eval reporting) and names the version of the format:

```ts
schema: "hillclimb/v2",
```

Version 2 uses JSON as its dialect. Its field names are written in `snake_case`, as in `perf_fields` and `metrics_md`, and its arrays preserve order, so items keep the sequence in which they were written.